A bike shop assistant has its own inventory lookup, which the shop's server runs, and it can also search the web for reviews. One response shows Claude requesting both at once, but no search results appear, and the developer suspects that the search failed.

The search has simply not started. On the Claude Messages API, web search is a server tool that the API runs, while the inventory lookup is a client tool that the application runs. When Claude calls both in one group of parallel tool calls, the API returns `stop_reason: "tool_use"` rather than `pause_turn`, and holds the search back.

To continue, the shop's server runs the inventory lookup and returns its output as a `tool_result` block in the next request. The API performs the web search during that request. The application supplies results only for its client tools.